Patent-drafting software at a small startup touches many parts of the Claude API: it uploads prior drawings, applies a custom skill, counts tokens, and runs long agent sessions. The team is dropping its workspace API key and wants the replacement credential to do everything the key did.

Workload Identity Federation replaces the key with a short-lived token minted from an identity provider's JWT, and the federation rule's `oauth_scope` decides what the token can call. Setting it to `workspace:developer` matches the access that a workspace API key in the same workspace has.

The scope covers all non-administrative Claude API endpoints in the rule's workspace: Messages (streaming and token counting included), Models, Managed Agents and their sessions, Files, and Skills. It does not grant the Admin API. During the migration, the team unsets `ANTHROPIC_API_KEY`, because that variable overrides federation entirely.